**Worked Example: A Google Ads Advertiser Starts Using Microsoft Ads by Markifact**

Consider a marketer who already advertises on Google Ads and wants to run Microsoft Ads (also called Bing Ads) campaigns through Claude. The Microsoft Ads by Markifact plugin has two named components, getting-started and microsoft-ads, and her tasks can be matched to them in order.

She begins without knowing the plugin's workflow. That is the situation getting-started is intended for: onboarding and guidance. It teaches how to use the Markifact plugin to discover and run marketing operations, how to select connections and accounts, and how to work with files.

Her first advertising task is bringing her Google Ads work across. Google Ads imports are among the stated uses of microsoft-ads, the component for working with Microsoft Advertising through Markifact. Keyword research is on the same list, so her search for new keywords falls to that component as well.

Next she wants a new campaign. Markifact says that the plugin's Microsoft Ads (Bing Ads) MCP builds Search and Performance Max campaigns and manages budgets, bids, keywords and negatives. Markifact also says that every change waits for the user's approval, so by that account the campaign and any later bid or budget adjustment are held until she agrees to them.

Once the campaigns are running, she wants to review the results. Markifact lists reports and audits among the things its MCP runs, and microsoft-ads is meant for Microsoft Ads reports, account audits, search terms and negatives, and recommendations.